**Finding the right profile group in the Employment Counsel plugin**

To update HRIS, Slack or document storage status and fallbacks in Anthropic's Employment Counsel plugin, a user picks the integrations group. Matter workspaces, leave tracker cadence and expansion project paths fall under workflow. Privileged labeling, interview protocol and audience-specific summary templates belong to investigation preferences, while the handbook file path, state supplements approach and review cadence belong to handbook. HR partners, the people team lead, outside counsel, the escalation chain and the investigation sponsor are kept under people. The command that shows and edits these groups is `/employment-legal:customize`, from anthropics/claude-for-legal.